`external_key.recovered` shouldn't gate the end of an incident with a customer-managed encryption key on Claude Platform, because this organization webhook event (beta) might not arrive. After a fix, repeat your own checks: validate the key with `POST /v1/organizations/external_keys/{external_key_id}/validate`, then send a Messages API request in each workspace that uses the key. A `cmek_key` error, such as `cmek_key_disabled`, can last a few minutes after the fix.